**Questions developers ask before lowering effort on the Claude API**

*Prompt caching and batching are already on. Why is effort handled more cautiously than they were?*

Caching and batch processing are free wins: they lower the bill without lowering output quality. Effort and budgets are the first levers that pay for savings with capability. A lower setting can finish fewer tasks, so it has to be measured against an eval, meaning a set of sample requests with an outcome check. Change one thing per run so that any movement in pass rate or cost has a single cause.

*Should I try a cheaper model first?*

No, provided the current model exposes an effort parameter (not every model does). Effort, set through `output_config.effort`, scales how much the model thinks and how deep its tool calls go while the model stays the same. Sweep it across its levels before touching the model choice.

*What does the sweep tell me?*

Comparing pass rate and cost across levels gives a curve with one of three shapes:

- **Flat:** the lower setting handles this workload.
- **Steep:** the higher setting earns its cost, and the team now has a measured number for it in place of a fear.
- **Mixed:** some tasks pass at one setting and fail at another, and the result should name them.

*Can I reuse one result for all my services?*

A curve belongs to one workload on one model. A flat result for a summarizer says nothing certain about a coding agent. Keep the sample and the outcome check, and run the sweep again after a model migration, a major prompt change or a shift in the workload.